# Scenario: from repeated blocks to a saved auto mode configuration

Priya works in Claude Code with auto mode on, so a classifier reviews tool calls in place of routine prompts. She has never written `autoMode.environment` entries, which name the infrastructure the classifier should trust, and several actions have been blocked. At the end of a turn, a dialog titled "Teach auto mode about your environment?" offers to run `/auto-mode-setup`. Picking **Don't show again** would silence the offer while keeping the command, but she accepts.

After she answers the opening questions, the scan runs in the background. It covers the project's git remotes, config files, `README.md`, and `CLAUDE.md`, plus her `autoMode` and `permissions.allow` settings. From her recent sessions in this project it takes hosts, buckets, and command names out of the commands Claude ran. The messages she typed are never included.

The draft appears with environment entries and one `soft_deny` rule, meaning a block on a destructive action that user intent can clear. She dislikes one entry, but a draft is taken or rejected in full, so she accepts and plans to edit `~/.claude/settings.json` later.

In the saved file, the `soft_deny` list includes `"$defaults"`. Claude Code adds that string to every `allow`, `soft_deny`, or `hard_deny` list the draft adds entries to, which keeps the built-in rules she hasn't replaced in effect. Had she previously written an `allow` list without `"$defaults"`, Claude Code would not have inserted it there.

One more offer follows the save. Her file has a `permissions.allow` rule, `Bash(*)`, that auto mode ignores, and Claude Code offers to remove it. Rules that auto-approve destructive commands get the same offer. She removes it, edits the entry she disliked, and runs `claude auto-mode config`.